**`CallToolResult(content = ...)` for successful MCP tool calls in Kotlin**

`CallToolResult` is the value that a tool execution handler returns in the Model Context Protocol (MCP) Kotlin SDK, version 0.16.0. For a successful text result, its `content` argument is given a list of `TextContent` items, each wrapping one string. In the example, `alerts` is a `List<String>` of formatted weather alerts from the server's `getAlerts` helper, and `map` yields one text item per alert. The expression is the last line of the `server.addTool` lambda.

```kotlin
val alerts = httpClient.getAlerts(state)
CallToolResult(content = alerts.map { TextContent(it) })
```